# Decision guide: which MCP HTTP transports to support

This guide is for people building on the Model Context Protocol (MCP) at revision 2026-07-28.

**Starting something new?** Choose Streamable HTTP. The HTTP+SSE transport from protocol version 2024-11-05 (SSE stands for Server-Sent Events) has been deprecated since `2025-03-26`. The feature lifecycle policy (SEP-2596) classifies it as Deprecated, and a future revision may remove it. New implementations SHOULD NOT adopt it.

**Already running HTTP+SSE?** Existing implementations SHOULD migrate to Streamable HTTP.

**Running a server whose users still have HTTP+SSE clients?** Add the Streamable HTTP MCP endpoint and go on hosting the old transport's two endpoints, SSE and POST, beside it. One shared endpoint for the old POST traffic and the new MCP traffic is possible, at the price of possibly needless complexity.

**Writing a client that must reach HTTP+SSE servers?** Accept a server URL from the user, knowing that it may lead to either transport. Begin by POSTing a request to it with both content types in the `Accept` header:

```text
Accept: application/json, text/event-stream
```

A successful POST lets the client assume the server speaks Streamable HTTP.

**Talking to peers on Streamable HTTP `2025-03-26` through `2025-11-25`?** These versions share the transport's name but work differently from 2026-07-28. Falling back to the legacy `initialize` handshake during version negotiation is only part of the work. A client or server that needs to interoperate with such a peer also implements the behavior laid out in that peer's revision, such as `2025-11-25`.